`text/plain` is a content type that some LLM gateways put on their non-streaming reply. In Claude Code releases before v2.1.271, a reply containing a valid Claude API message under a non-JSON content type like this one still ended the turn with `API returned an empty or malformed response`, the error shown when the non-streaming retry of a failed streaming request returns something Claude Code doesn't accept as an API message.